**Q: Our deploy check reads each agent's definition and passes if `web_fetch` is in the tool list. Good enough for self-hosted Claude Managed Agents?**

That check can pass while the tool is unusable. Web tools have to be turned on first, and the server's inference provider has to support the tool. `web_fetch` works with `anthropic`, `foundry`, and `gateway` in the `anthropic-messages` format. `web_search` works with those and with `vertex`.

On any other provider or gateway format, the agent runs without the tool, no error appears, and the definition keeps listing it. Check the provider and format as well as the list.

Where a web tool is unsupported, use a custom tool or an MCP server for web access. Custom tools, MCP tools and the tools that your workers run are available with every provider.